A closed call in a Claude Managed Agents (beta) session with async tools carries an error result that the developer didn't send. The server closes calls in situations such as an interrupt. If the work behind that call must not continue, stop it in your own code. Error results also appear on denied calls and on built-in or MCP calls that fail.